**Q: My MCP server runs on my laptop over stdio. I've started wiring up the OAuth browser login I keep reading about. Am I on the right track?**

A: That flow isn't meant for your setup. The OAuth authorization flow in the Model Context Protocol (MCP), in which a client gets a `401 Unauthorized`, sends the user to a browser and returns with an access token, is for HTTP-based transports.

A server that uses the stdio transport should retrieve its credentials from the environment instead. Because a stdio server runs locally, it has a second option as well: it can use credentials from libraries embedded in the server. The OAuth 2.1 flow becomes relevant if you serve your MCP server over HTTP.